Code with Claude, the series of developer events hosted by Anthropic, was scheduled in three cities on three dates. San Francisco came first on May 6, London followed on May 19, and Tokyo was set for June 10. Each date was planned as a day of hands-on workshops, live demos of new capabilities, and conversations with the teams behind Claude.